**Deciding how much recent history to keep**

Kenji runs a small server that passes factory sensor alarms to agents. The alarms are pushed to him and cannot be fetched again. He wants clients that check in a few minutes late to still see them, without memory growing during a noisy shift.

In the MCP Events extension (SEP-3415, Final, created 2026-10-05), such alarms are an emit-only event type, and polls are answered from an in-memory ring buffer of emitted events. The proposal's non-normative appendix shows a Python server SDK that sizes the buffer when the server is created:

```python
server = MCPServer(
    emit_buffer=EmitBuffer(
        max_age=timedelta(minutes=10),
        max_events=10_000,
    ),
)
```

`max_age` decides how long an event is retained, here ten minutes. `max_events` is a cap that applies per event type, here 10,000. The buffer lives in memory only, so a restart of Kenji's server empties it.